At the end of each term, a school's IT coordinator wants her app to clear out the old lesson drafts that it created in Zoom Docs. The app can already create files and edit their details, so she assumes removal is included.

Zoom's classic OAuth scopes, the named permissions an app holds, treat deletion separately. In the classic scopes reference of the Zoom plugin for Claude (`anthropics/knowledge-work-plugins` repository), `docs:write:admin` lists only "Create a new file" and "Modify metadata of a file". The "Delete a file" API is not listed under it. Deletion has two scopes of its own, `docs:delete` and `docs:delete:admin`. Both are described as "Delete a file", and each is associated with that single API and nothing else. Her cleanup feature therefore needs one of these two delete scopes added alongside the write scope.